An operations lead at a naming agency keeps an inventory of everything that the team adds to Claude. A strategist has asked for a way to check proposed brand names for conflicts, and the lead needs to record exactly which tools the addition brings.

The addition is Haloo Trademark Clearance, a Claude marketplace listing that connects Claude to Haloo for trademark clearance workflows. It provides two tools:

```
get_clearance_report
search_trademark
```

Those two names are what go in the inventory. For everyday use, the strategist asks Claude for what she needs, such as a clearance search for a new brand name, alternative name options if conflicts are found, or a draft trademark application. The lead can also note the scope beside `search_trademark` and `get_clearance_report`: each Haloo search covers one mark in one jurisdiction.